**Price filter in tres-asset-balance-validation**

The tres-asset-balance-validation skill, which compares TRES Finance wallet balances with DeBank as part of the TRES Finance plugin for Claude Code, applies a price filter. Any token with `price < $0.01` is excluded from all of its reports. The skill describes the tokens this removes as zero-price, null-price or micro-cap. The price filter is also among the topics explained in the report's Notes & Caveats.